**My coding agent has a large cached history, and mid-task I need to tell Claude to leave the test files alone. How do I lay out the request so the cache survives?**

Use a mid-conversation system message, available in the Claude Messages API on supported models such as Claude Opus 5.6. Put `cache_control` on the last block that stays the same across requests: the end of the top-level `system` field, the end of the tool definitions, or a stable point in the message history. Append the `role: "system"` message after that breakpoint, as in this tail of `messages`:

```json
[
  {
    "role": "user",
    "content": [
      {
        "type": "tool_result",
        "tool_use_id": "toolu_02",
        "content": "...",
        "cache_control": { "type": "ephemeral" }
      }
    ]
  },
  { "role": "system", "content": "Do not modify the test files." }
]
```

The instruction comes after the cached prefix, so the prefix hash is unchanged and the cache still hits.